A mobile developer has made her first small patch to Anthropic's Java client library and wants to check that nothing broke. She expects an afternoon of configuring some stand-in for the real service before any check can run.

Usually there is nothing to set up. In the anthropics/anthropic-sdk-java repository, most tests run against a mock server, a substitute for the API that is generated from the OpenAPI spec, the machine-readable description of the API. One script handles it:

```sh
$ ./scripts/test
```

`./scripts/test` starts the mock server and shuts it down when it finishes. She does not have to say where the spec is either, because the spec URL is read from `.stats.yml` and no path is needed.